**Checklist: narrowing Claude configurations from the full list to the finalists**

Use this during a measured latency search on the Claude API, where speed changes are compared on an eval. A configuration is a model, an effort level and a thinking setting taken together. Noise is the gap between two side-by-side runs of the baseline, the current setup.

**The list**
- All current-generation models the account can call are present, including those above today's model.
- Older models appear only because the project runs one now or because they were requested.
- Each model is paired with every effort level and thinking setting (on, off, up-front thinking off) that it accepts.
- No other lever differs from the baseline.

**The quick first pass**
- The task subset is stratified, includes the hardest tasks, and has enough tasks for the chosen percentile.
- Any postponed configuration was picked by highest measured cost and seconds per task, never by list price.
- Every model still runs at least at its default settings.

**The cut**
- A configuration is dropped for quality only if it is under the quality bar by more than the margin written down beforehand.
- A configuration is dropped for speed only if another beats it by more than the noise and it offers neither better quality nor lower cost.
- One whose measured cost per task exceeds the cost limit by more than the noise is marked "above your cost limit" and receives no full pass.

**The finalists**
- Everything that remains runs on the full eval.
- The best configuration within the cost limit goes forward.
- The best at no more than today's cost goes forward too, if it is a different one.
- Every configuration tied with either of those goes with them.